# A note to a new teammate about schema metadata and strict tools

Welcome aboard. Before you turn any of our Zod schemas into Claude API tools, here is the trap that catches people. We use structured outputs in two forms: JSON outputs, where Claude's response follows a schema, and strict tool use, where a tool carries `strict: true`. Both go through one grammar pipeline and share the same JSON Schema limitations. The difference is who cleans the schema first.

Zod's `.meta()` can attach keywords that JSON Schema does not define, such as a custom `x-order`. ArkType's `.configure()` and Pydantic's `json_schema_extra` can do the same. The TypeScript and Python helpers for JSON outputs move those keywords into `description`. Strict tools and raw schemas keep them, and most such keywords produce a 400 error that names the offender. A schema taken from an MCP server and sent as a strict tool can carry them as well, so remove them yourself.

Two cases need more than deletion. OpenAPI's `nullable` carries meaning, so replace it with a type list like `"type": ["string", "null"]`. If that schema has `enum`, `const` or `allOf`, make it one `anyOf` branch with `{"type": "null"}` as the other. The keyword `example` and Pydantic's `ge`, `gt`, `le`, `lt`, `multiple_of`, `max_digits` and `decimal_places` fail only on an object or beside `anyOf` or `$ref`. Elsewhere they pass and enforce nothing.

You may also be asked what is retained. Zero data retention eligibility is qualified: prompts and Claude's outputs are not stored, the JSON schema is cached for up to 24 hours since last use, and restrictions apply to Covered Models. This covers strict tools too.

Some rules and limits differ on Claude 5.5 and earlier models.